**What session lifecycle should each of my Zoom Video SDK clients follow if I'm shipping on several platforms?**

Use the same one everywhere. The Zoom plugin for Claude, a partner-built plugin in Anthropic's knowledge-work-plugins repository, recommends in its guide "Native Video SDK Multi-Platform Delivery" that the session state machine, meaning the ordered stages a session passes through, stay consistent on each platform. The sequence it gives is:

```
init -> join -> media -> leave
```

That applies across the four platforms the guide covers: Android, iOS, macOS, and Unity. Keeping these state machines consistent is the second step of its four-step delivery model, coming after standardizing the backend token service contract.